The upload screen of a franchise-management tool shows a rough size preview for each lease, computed by dividing characters by four. The developer notices that the preview keeps landing below the input tokens that Claude's responses report.

Anthropic's measurement on legal text offers a closer starting ratio. Its example summarization request on a sample sublease agreement used about 105,000 input tokens on both Claude Opus 5.5 and Claude Haiku 5.5, which works out to about 1 token per 2.8 characters. Applying that rate, Anthropic estimates 108,000 input tokens for a 300,000-character agreement.

Changing the divisor to 2.8 brings the preview in line with that measurement. The ratio comes from one sample agreement on those two models, and Claude Opus 5.6 token counts can differ from those of Claude Opus 5.5.